**Swap the beta, don't stack it, for Claude memory stores**

A developer writing raw HTTP against the Claude API has been sending `managed-agents-2026-04-01` to `/v1/agents` and now adds a call to `/v1/memory_stores`. Keeping the old value and appending the memory beta fails with a `400` error:

```http
anthropic-beta: managed-agents-2026-04-01,agent-memory-2026-07-22
```

SDK users avoid the problem because the SDK selects the header per endpoint. On the Claude API, the memory store path and its sub-resources need the Managed Agents value removed and `agent-memory-2026-07-22` sent in its place, every time.